The "Move chats into projects" beta, which lets users move their own chats into their private projects, is classified in Anthropic's Claude changelog by three labels. Its product is Claude, its feature is Projects, and its account type is Individual. The entry carrying these labels is dated Dec 14, 2026, and it names Pro, Max, and Ultra as the plans that have the beta.